**Letting users start a task by name**

Some tasks are ones a person kicks off on purpose instead of describing them to Claude, such as producing a weekly report. A Claude plugin can offer such a task as a named action, for example `/your-plugin:weekly-report`, which the person runs directly. These named actions are called commands. Developers add them only when that need exists, since they're one of the optional plugin pieces.